**Tags are just a set of labels, right? I was going to dedupe them with a hash set before writing my hillclimb state file.**

Dedupe them if you like, but keep the order, because position carries meaning. In version 2 of the hillclimb state schema, `tags` on an `Example` (one eval case in `state.json`) is an ordered array of strings. The report UI clusters rows by `tags[0]`, the primary grouping key, and treats every later entry as a secondary filter. The array replaced the singular `category` field from v1, so the value you once stored in `category` now goes first.

```json
{ "tags": ["geometry", "multi-step", "short-answer"] }
```

A case tagged this way is grouped under `geometry`. If an unordered set moved `multi-step` to the front, the row would land in a different cluster.